The "Non-fillable fields" instructions in FORMS.md, from the research-agent demo's pdf skill in anthropics/claude-agent-sdk-demos, cover PDFs that lack fillable form fields. Claude must visually determine where data belongs and add it as text annotations. Four steps are required, to be followed exactly: convert the PDF to PNG images and determine field bounding boxes; create a JSON file with field information along with validation images showing the boxes; validate the bounding boxes; and use the bounding boxes to fill in the form.